**Retrospective: three corrections to our Managed Agents session launcher**

Our C# launcher starts sessions on Claude Managed Agents, a beta API reached through `client.Beta`. A session is one run of an agent inside an environment. We changed three things after the first week.

**We stopped making a new agent per run.** Agents persist, so the launcher had been producing duplicates. Creation moved to a setup step that stores the agent and environment IDs, and the launcher now only references them.

**We moved the budget into session creation.** The first version started a session and planned to attach a spending limit afterward. That is impossible, since a budget can't be added once the session exists. We also had the unit wrong in our draft: `Amount` is a string counted in cents, so our intended $25.00 is `"2500"`, and `"25"` would have meant 25 cents.

```csharp
using Anthropic.Models.Beta.Sessions;

var session = await client.Beta.Sessions.Create(new()
{
    Agent = agent.ID,
    EnvironmentID = environment.ID,
    AsyncTools = new BetaManagedAgentsSessionAsyncToolsEnabledParams(),
    Budget = new() { MaxListCost = new() { Amount = "2500", Currency = "USD" } },
});
```

Here `agent.ID` and `environment.ID` stand for the identifiers saved during setup.

**We fixed the trace links in our logs.** The launcher logged `https://platform.claude.com/workspaces/default/agents/sessions/{session.ID}` for every run. That form applies to API keys in the Default workspace, and ours is in a different one. The path segment `default` has to be replaced with the workspace ID, so the launcher now reads that ID from configuration when it builds the link.